Mara owns a small pottery studio and handles its social accounts herself between classes. She already uses Claude for writing, and she wonders whether she can run her unpaid social posting from the same place instead of opening each network separately.

The Claude marketplace lists a plugin for this called Windsor.ai for Social Media. Its listing describes it as a way to "Publish and manage organic social from Claude through Windsor.ai." Organic social means the ordinary posts and replies on an account, as opposed to paid advertising. The work starts in Claude and passes through Windsor.ai to the networks.

The listing names Instagram, Facebook Pages, LinkedIn company pages, Threads and Google Business Profile. It covers publishing posts, handling comments and reviews, updating Google Business Profile details, and reporting on results such as reach and follower growth.